**Source choices for a competitive comparison in Claude Cowork**

Two kinds of source shape a competitive comparison in Claude Cowork. Your own positioning doc is the anchor: including it means the "where we win" rows use your language rather than the competitor's framing. The competitor's public materials, namely pricing pages and datasheets, are the other side. Those are what prospects see, so comparing against them keeps the sales deck defensible in front of a customer.